**Is there a ready-made way to get Claude to prep me for all of next week's meetings? And how long does it take?**

Yes. Claude Academy has a use case called "Prep call look-ahead" that does this in Claude Cowork. It produces an agenda and the background context for every meeting on your calendar in the coming week. Claude Academy lists it as taking about 10 minutes. The steps are to optionally add the Productivity plugin, connect the tools you want Claude to use, point Claude at a folder for the week, and paste in a prompt asking for per-meeting context, short agendas and one combined week-ahead document.